**Progress updates arrive as thinking blocks, blank by default**

Progress updates are the notes written between tool calls by the Claude models that produce them, which is not every model. The Claude API returns these notes as thinking blocks, and those blocks are empty by default. An agent can therefore look silent during a series of tool calls even though notes are being written. The remedy for a quiet agent is to show the progress updates.